**We federate a lot of MCP servers behind one client. Must we load every single tool at startup?**

No. A Model Context Protocol (MCP) client that federates many servers can use progressive tool discovery instead of loading every tool upfront.

The basic pattern is the upfront one: the AI application requests the tools of all connected servers with `tools/list` and merges them into one registry that the language model can access. Progressive tool discovery is the alternative to that full initial load, and it is an option for clients in your position, not a requirement.